Next-day retention rose by 10% across 4,000 users when a health app began passing its entire onboarding, roughly 50 slides of personal history, to Claude Opus in a single pass. Opus's large context window, which is how much text it can take in at one time, made that possible. The result was reported by Juno, an AI health assistant for people with chronic illness, in Anthropic's customer case study.